**Key capabilities of the Asana plugin**

The Asana plugin for Claude Code names six key capabilities in its marketplace listing: task creation and management, project tracking and status updates, user and team organization, goal updates, typeahead search, and section management. Beyond those, the plugin can manage assignments and search across Asana workspaces.